**Four kinds of prompt content to flag before folding subagents**

A line like "ask the router to call X first" is an instruction about another agent, and it is one of four kinds of prompt content worth recording before subagents become skills and tools in a main agent. The other three are persona and tone instructions, rules that actually function as hard limits, and the rules various teams have added to the router's prompt, with attention to any that contradict one another. Claude is told to note all four while reading each prompt in Step 0 (Audit) of Anthropic's single-agent-loop-kit skill.